Every time the trail-recommendation app calls Claude, its backend adds the token count to a counter in a home-made table. Two services forgot to log, so the totals for past months can't be trusted, and nobody can say which teammate or automated job sent which requests.

Claude Platform already reports this history. The Usage and Cost Analytics API, which is in beta, returns historical token usage and cost for a Claude Console or Claude Enterprise organization. The developer picks the dimensions to break the numbers down by, such as model, workspace, API key, or the user or service account behind each request.

The trail app's company has a Claude Console organization, so the data it gets back is similar to what the Usage and Cost pages of the Claude Console show, except that code can query it.